Planning costs for a birdwatching guide that researches local sightings, a developer budgets a fee for every web search and another for every page the agent opens. Only the first of those two per-request fees exists.

In Claude Managed Agents, in beta on the Claude API and Claude Platform on AWS, the session's `usage` field includes `server_tool_use`, which counts server-executed tool requests for pricing:

```json
"server_tool_use": {
  "web_search_requests": 3,
  "web_fetch_requests": 0
}
```

Web search requests are priced into the session's list cost per request, so these three searches are already reflected in `list_cost`. Web fetch requests carry no per-request charge and are not metered. As a result, `web_fetch_requests` reads `0` even when the agent fetched pages, and it cannot serve as a count of pages opened.